**Q: Before anyone writes code, which design decisions should our Claude Compliance API integration doc settle?**

Settle three. First, choose a feed-consumption pattern: how your system will read the Activity Feed, the event records at `GET /v1/compliance/activities`. Second, plan SIEM correlation, that is, how those events will be correlated in your security information and event management tool. Third, decide on your retention approach.

One more input may deserve a line in the doc. Changes on the Security posture page can also be brought into a SIEM and other security tools through the Compliance API.

While picking the consumption pattern, remember that all `/v1/compliance/*` endpoints share a limit of 600 requests per minute for each parent organization, or for each organization in the case of a standalone Claude Console organization.